**Q: My batch jobs set `max_tokens` to 200,000 and include the `output-300k-2026-03-24` beta header. After switching to Claude Opus 5.6, they error out. Did the header change?**

The header doesn't help on this model. Extended batch output, the beta feature that lifts the output cap for batch requests, isn't available on Claude Opus 5.6. Any batch request to it with `max_tokens` over 128,000 returns an error, whether or not `output-300k-2026-03-24` is attached.

Lower `max_tokens` to 128,000 or less. The parameter is `maxTokens` in Java and PHP, and `MaxTokens` in C# and Go. If one of your jobs really needs a longer output in a single turn, leave it on the model where the header worked, such as Claude Opus 5.5.